Two checks come first for a developer who wants to accept Claude accounts on an app's login page. Does the developer hold the Admin role in a Claude Console organization? Is that organization managed through a cloud provider? The Admin role is required, and cloud-provider-managed organizations are unable to create an app. These are the prerequisites for setting up Sign in with Claude, which is in beta.